Seven deliverables come out of a full corrective-action run. A quality team gets an NCR (nonconformance report) written in its own controlled template and a containment plan sorted by urgency. It also gets a finding on recurrence that says whether the last fix held, candidate causes in ranked order with tests to tell them apart, a draft 8D, an evidence appendix and a customer pack that has been redacted. Together these form the output of `inspection-to-capa`, a Claude for Manufacturing skill.